Reviewing pull requests at a travel startup, Malik spends too much time on style problems in files that teammates changed with Claude Code. He wants a checking tool to run by itself whenever a file is edited.

The Code Quality Checks pattern runs linters or formatters on file edits. It belongs to "Common Hook Patterns", the reference in the plugin-dev plugin's hook-development skill, found in Anthropic's anthropics/claude-plugins-official repository. The hook is of type `command`, meaning it runs a shell command, and it is attached to the `PostToolUse` event with the matcher `Write|Edit`:

```json
{
  "PostToolUse": [
    {
      "matcher": "Write|Edit",
      "hooks": [
        {
          "type": "command",
          "command": "bash ${CLAUDE_PLUGIN_ROOT}/scripts/check-quality.sh"
        }
      ]
    }
  ]
}
```

The configuration only names the script, `check-quality.sh` under `${CLAUDE_PLUGIN_ROOT}/scripts`, and the linter or formatter call goes inside it. The pattern's stated use is automatic code quality enforcement.